**The MCP tunnels page and tunnel ownership**

`platform.claude.com/workspaces/default/resources/mcp-tunnels` is the Claude Console page where MCP tunnels (research preview on Claude Platform) are created. Every tunnel made there is tied to exactly one workspace: whichever is selected in the sidebar's workspace picker at that moment. Check the picker before clicking **New tunnel**. The count limit works at a different level from ownership, because the cap of 10 active tunnels applies to the organization as a whole rather than to each workspace.